`anry-bootstrap` is a component of Anry, the Claude marketplace plugin made by Flowganise Pty Ltd. Its description names three kinds of question it is for. The first is any question about a site's revenue, conversions, paid ads performance, setup or what visitors did. The second concerns how the site is found on Google. The third is what ChatGPT, Perplexity, Google AI Mode or Claude answer.